SK Telecom's post-call processing, powered by Claude in Amazon Bedrock, automates routine work after a customer call, such as summarization and topic classification. Anthropic's case study on SK Telecom puts the response quality of this processing at approximately 89% of that of human agents. The figure is approximate, and it uses human agents' work as the benchmark.